**Can I fully test an MCP App on localhost?**

Only partly. An MCP App is interactive UI that your MCP server renders inside a Claude conversation, and testing it has two stages. On your own machine, you can check from the command line that the server advertises its UI the way an MCP Apps host expects. Seeing the UI actually render is a different matter: that requires hosting the server somewhere Claude can reach it. Claude's MCP Apps quickstart, which adds a dice UI to the `roll_dice` tool, stops at the local command-line check for this reason. A passing local check tells you the server advertises the UI correctly, but you won't see the dice drawn until the server is hosted.